Marta is the organization Owner for Claude at a furniture retailer. She wants Claude in Slack to call the company's AWS APIs, and she assumed that filling in a dialog in the Claude console would be the whole job.

Claude Tag's federated agent access, in which Claude presents a short-lived signed token instead of a stored credential, has two sides. Marta makes the connection in the console. The system that accepts the token is configured by the company's own cloud or gateway administrator. For her case that is the AWS IAM administrator. For other connection types it is the gateway operator, the Google Cloud IAM administrator, or the operator of the authorization server.

That person sets the system to trust Anthropic's issuer and to check that each token's subject belongs to the organization. Each connection type's setup page lists the values to configure.